If Claude in Slack reports that it can't reach a host over SSH, or a database's native protocol times out, asking your admin to add that connection won't help, because no such connection can be added. Check whether the service offers an HTTP API, and if it does, request a connection to the API. The limit comes from the Claude Tag component that traffic passes through, which handles nothing but HTTP and HTTPS: Agent Proxy.